Cutting a principal off from models entirely on Claude Platform on AWS means closing two paths: synchronous inference and batch inference. Each path has its own IAM action, and blocking one has no effect on the other. This policy denies both `CreateInference` and `CreateBatchInference` on one workspace:

```json
{
  "Version": "2012-10-17",
  "Statement": [
    {
      "Effect": "Deny",
      "Action": [
        "aws-external-anthropic:CreateInference",
        "aws-external-anthropic:CreateBatchInference"
      ],
      "Resource": "arn:aws:aws-external-anthropic:us-west-2:123456789012:workspace/wrkspc_01AbCdEf23GhIj"
    }
  ]
}
```

Dropping either action from the list means that route to a model is no longer denied.